The frontend-design skill (anthropics/claude-plugins-official on GitHub) locates the origin of distinctive visual choices in the subject itself: its industry, subject matter, materials and vernacular. When a design brief does not say what the product or subject is, the skill tells Claude to identify it before designing and confirm with the client. The proposal can consist of one concrete subject, the design's audience and the design's primary job. Anything in Claude's memory about the client's preferences, or about what they are building, is to be used as a hint.